**Editing or removing an existing link by keyboard in Claude Docs**

Changing a link, copying it, opening it, or removing it can all be done without a mouse in Claude Docs. These four choices make up the link's actions. To bring them up, move the cursor into the linked text and press the Link shortcut, which is Cmd+K for Mac users and Ctrl+K for Windows users.